**Comparing find-leads and first-customers in the Meerko Plugin**

Two components of Meerko, an outbound email plugin listed on the Claude marketplace, help a user work out whom to contact. They differ in what they start from and in what they return, according to the plugin's listing.

| | find-leads | first-customers |
|---|---|---|
| Starting point | The user's ideal customer | The user's website |
| Result | A lead list | 10 companies that could buy from the user |
| Contact detail named | Verified emails | Who to talk to at each company |
| Server used | Meerko MCP server | Meerko MCP server |

**Input.** With find-leads, the list is built from the customer the user would ideally sell to. With first-customers, the work begins from the user's own website.

**Output.** The description of first-customers gives a number: it finds 10 companies that could buy from the user and identifies the person to talk to at each one. The description of find-leads promises a lead list whose emails are verified.

**Common ground.** Both components use the Meerko MCP (Model Context Protocol) server, and so do the plugin's other three components, which are pipeline, triage-replies and write-sequence. Alongside those five, the plugin includes a connector named Meerko that connects to api.meerko.ai.

A user who can already describe an ideal customer has the input that find-leads works from. A user who would sooner begin from a company website has the input for first-customers.